Batch API access on Claude Platform survives turning off Anthropic Human Review, Anthropic's review of automated safety findings, except for organizations with a Legacy Zero Data Retention (ZDR) arrangement. In such an organization, workspaces that have moved to Enterprise Frontier Safeguards are caught by the exception too. The alternatives are the Messages API, or sending batches from a workspace that has Anthropic Human Review on.